**Q: All I saved was the session ID. How can Java code look up the ID of the GitHub repository attached to a Claude Managed Agents session?**

List the session's resources, which include any mounted repositories, and read the ID from the repository entry. The Anthropic Java SDK exposes this in the beta namespace as `client.beta().sessions().resources().list(session.id())`. Entries are in `data()`, and `.asGitHubRepository().id()` returns the resource ID of a GitHub repository entry:

```java
var listed = client.beta().sessions().resources().list(session.id());
var repoResourceId = listed.data().get(0).asGitHubRepository().id();
```

This example reads the first entry, so it assumes that entry is the repository you want. The resource ID is what you pass later to `client.beta().sessions().resources().update(...)`, for example to rotate the repository's token.